**My plugin marketplace is just a folder on disk. I typed `/plugin marketplace add tools/my-marketplace` in Claude Code and it treated that as a GitHub repo. Why?**

Claude Code reads a bare `name/name` as a GitHub repository, so a relative path has to start with `./` or `../`. Typing `./tools/my-marketplace` fixes your command. For a local marketplace you can give a relative or absolute path, pointing either at a directory that holds `.claude-plugin/marketplace.json` or at the JSON file itself. A folder directly under your current directory looks like this:

```text
/plugin marketplace add ./my-marketplace
```